The Instagram plugin for Claude lists three included items. One is a connector, itself named Instagram, that connects to `mcp.lia.im`. The other two are components called `configure` and `inbox`: the first explains how to connect an Instagram account to Claude, and the second reads, triages and answers Instagram direct messages and comments.